# Runbook: rolling back a regression in a Claude Managed Agents agent

**Applies to:** Claude Managed Agents (beta), when an update to an agent (the persisted configuration that sessions reference) has made results worse.

**Background.** Each update that changes an agent creates a new, immutable version, so the earlier configuration still exists. A session pins its version at creation. Sessions that were already running when the bad update landed are therefore still on their original version.

**Precondition.** The team stored `agent.version` alongside `agent.id`. Rollback and side-by-side A/B tests both rely on a single versioned agent; an application that calls `agents.create()` on each run has neither.

**Step 1: find out which sessions are exposed.** Look at how sessions are created. The string shorthand `agent: "agent_abc123"` means the latest version, so every new session created that way picks up the regression.

**Step 2: pin new sessions to the last good version.** In TypeScript, where `client` is the SDK client and `id` and `version` are the stored values:

```typescript
const session = await client.beta.sessions.create({
  agent: { type: "agent", id, version },
  // other session fields unchanged
});
```

**Step 3: compare if the cause is unclear.** Start some sessions pinned to the old version and others pinned to the new one, then examine the results side by side.

**Step 4: fix the agent itself.** Update the existing agent with `POST /v1/agents/{id}`. The exception is an agent managed with the `ant apply` CLI command: edit its file and run `ant apply` again. An update made outside the files, even a quick one during an incident, makes the next `ant apply` refuse to run.